An engineer at a company that makes warehouse robots wants agents to work on the control software's Git repositories, with the Git traffic passing through a server that the company runs. She doesn't know how to get started or whom to ask.

The product that fits is self-hosted Claude Managed Agents, where a session can start with a repository cloned in its sandbox and the company's own server relays the Git traffic. To request access, she contacts her company's Anthropic account team.

A colleague's team may have asked already. If she belongs to a Claude Console organization that already has access, she signs in to the Claude Console at https://platform.claude.com and switches to that organization.